Engineers on Hye-jin's team work in a very large codebase and want Claude Desktop to treat one of the gateway's models as able to handle a million tokens. Hye-jin lets the app discover models from her LLM gateway and would rather not switch to a hand-written list.

She can mark the model at the gateway. Claude Desktop on third-party (3P) reads optional fields on each model object in the `/v1/models` response, and either of two signals marks a discovered model as supporting the 1M-token context window: `supports_1m: true`, or a `max_input_tokens` value of 1,000,000 or more.

```json
"supports_1m": true
```

The effect matches that of `supports1m` on an entry in `inferenceModels`, the explicit list that an administrator writes. If the app skips the `/v1/models` call, only the `inferenceModels` field counts.